**A tool call arrives, but no webhook or idle event follows**

With async tools enabled, a Claude Managed Agents (beta) agent can request a tool and carry on with something else. Its session then stays in the `running` status, so the `session.status_idle` event or webhook that a client expected for that call might never show up. The dependable signal is the call's own event, such as `agent.custom_tool_use`, which the client reads from an event stream that it holds open.